Priya runs a small events company. In a single week she might need a planning document, a pitch deck for a client, a poster concept and a live view of how bookings are going, and she has been juggling a separate tool for each.

Artifacts in Claude cover this range. An artifact is a piece of work that Claude builds for you, and the kinds include documents, slide decks, designs, animations and dashboards that update on their own. Priya can create and share them directly from a chat by telling Claude what she needs in plain words.

One condition applies: what a user can make and share depends on their plan. Before she promises her colleagues a self-updating dashboard or a shared deck, Priya should check what her Claude plan includes.